`requestDisplayMode({ mode: "inline" })` in the MCP Apps SDK returns a view to the Claude conversation, provided that the view supports `inline`. A view is one rendered instance of an MCP App's UI. One exception applies: while an approval or sign-in prompt is open, Claude refuses an `inline` request that comes from the side panel, the area next to the conversation. In this TypeScript, `app` is the view's `App` instance and `collapseButton` is a button in the view's HTML:

```ts
collapseButton.addEventListener("click", async () => {
  const { mode } = await app.requestDisplayMode({ mode: "inline" });
  console.log(mode === "inline" ? "back in the conversation" : "refused");
});
```